Approval gates for Agent Skills, the packaged workflow instructions that Claude follows, should cover five evaluation dimensions in an enterprise. Triggering accuracy asks whether the Skill activates for the right queries. Isolation behavior asks whether it works alone. Coexistence asks whether adding it harms other Skills. Instruction following asks whether Claude carries out its directions accurately, and output quality asks whether the results are correct and useful. These gates should be established before any Skill is deployed.